**A validation script that rejects new data**

A data engineer's nightly Python job pulls Claude usage into a warehouse. After her Enterprise organization enables the new unified Claude experience (chat and Cowork combined, labeled Chat and Cowork unified), the job fails with her own "unknown product" error. She suspects she needs new credentials.

She doesn't. Existing access keys for the Cost and Usage API and the Analytics API work for the new experience. The failure comes from her script, which checks responses against a fixed list. Scripts like that need the new fields and product values added:

```python
known_products.add("chat_cowork_unified")         # Cost and Usage API
known_fields.add("chat_cowork_unified_metrics")   # Analytics API rows
known_fields.add("chat_cowork_unified_daily_active_user_count")  # daily summaries
```

Here `known_products` and `known_fields` are her own Python sets. Analytics API daily summaries also add weekly and monthly active user counts, so her field list must allow those too.